An integrator has a warehouse service that can already sign a JSON Web Token (JWT) with its private key. He is unsure what to send to exchange that signed token for access to a Model Context Protocol (MCP) server.

Under the MCP OAuth Client Credentials extension, the client sends `POST /token` to the authorization server with four parameters:

```
grant_type=client_credentials
client_assertion_type=urn:ietf:params:oauth:client-assertion-type:jwt-bearer
client_assertion=<signed JWT>
resource=<MCP server URI>
```

The `grant_type` stays `client_credentials`, the signed JWT travels in `client_assertion`, and `resource` names the MCP server being accessed. The authorization server checks the signature with the client's registered public key and replies with an `access_token`. The warehouse service then attaches that value as a Bearer token to its MCP requests.